Turn-scoped system messages (Claude Messages API beta, header `mid-conversation-system-clear-at-2026-08-21`) reach the model only while no user message follows them. In this agent loop `messages` array, index 3 is cleared by the tool-result message at index 5, so its text is no longer sent. Indexes 6 and 7 are both delivered, in order. The cache breakpoint sits on the last `tool_result` block before them.

```json
[
  { "role": "user", "content": "Fix the failing test." },
  {
    "role": "assistant",
    "content": [{ "type": "tool_use", "id": "toolu_01", "name": "read_file", "input": { "path": "test_auth.py" } }]
  },
  {
    "role": "user",
    "content": [{ "type": "tool_result", "tool_use_id": "toolu_01", "content": "..." }]
  },
  { "role": "system", "clear_at": "next_user_message", "content": "Request independent reads in one turn." },
  {
    "role": "assistant",
    "content": [{ "type": "tool_use", "id": "toolu_02", "name": "read_file", "input": { "path": "auth.py" } }]
  },
  {
    "role": "user",
    "content": [
      {
        "type": "tool_result",
        "tool_use_id": "toolu_02",
        "content": "...",
        "cache_control": { "type": "ephemeral" }
      }
    ]
  },
  { "role": "system", "clear_at": "next_user_message", "content": "Request independent reads in one turn." },
  { "role": "system", "clear_at": "next_user_message", "content": "The shell exited with status 137." }
]
```